Voice mode, the beta spoken-conversation feature of the Claude apps, picks its starting model from the user's text chat history. When it is turned on, it begins with the model last used in text chat, for example Sonnet, Opus, or Haiku, and automatically switches to the latest generation of that model. The available models follow the user's plan, and Claude Fable is not currently offered in voice mode.